The product value `claude-tag` in `GET /v1/organizations/analytics/user_cost_report`, the legacy per-user cost report for Claude Enterprise plans, labels one-to-one direct messages with Claude Tag, which is Claude in Slack. Those direct messages are included only for members who have connected a Claude account. Claude Tag usage in Slack channels is a separate case: it has no user account, so this report leaves it out.